**Q: As I understand it, the Claude Customer Support Agent does its RAG through Amazon Bedrock, so I'd need to prepare things on the AWS side first. Have I got that right?**

You have. The Claude Customer Support Agent quickstart in anthropics/claude-quickstarts relies on Amazon Bedrock for Retrieval-Augmented Generation (RAG), meaning the app retrieves context from your content during conversations. Three things need to exist in AWS. One is an AWS account with Bedrock access. Another is a Bedrock knowledge base, created in whichever AWS region you want. The last is your documents or sources, indexed in that knowledge base. After that, you add the knowledge base's ID and name to the `knowledgeBases` array in `ChatArea.tsx`.